# Worked Example: Trimming a Payments-Debugging Agent

An online store runs on 30 small programs called services, such as one for search and one for payments. An agent built on the Claude API has 60 tools and must find out why more payments are failing. Three features each remove one source of tokens.

**Tool definitions.** At the start, each request includes definitions for all 60 tools, while most requests call for just 2 or 3. Tool search lets Claude look tools up instead. The GitHub tools, for instance, are looked up only when Claude needs to file an issue about the bug, and only their definitions join what Claude reads.

**Old logs.** The agent reads logs one by one, and each finished log is resent in later requests. Context editing, a beta feature, watches for a token count that the developer sets, 100,000 by default. Past that count, the API puts a brief removal note in place of each of the oldest tool results and does not alter the latest few.

**Per-service failure rates.** Payments might not be the only failing service, so the agent needs one call per service. Handled as ordinary tool calls, all 30 results would ride along in every later request. Programmatic tool calling has Claude write a few lines of code that perform the 30 calls, sort the results and retain the top 3, which are all that Claude reads.

**Result.** The agent can run tool search, context editing and programmatic tool calling together, since definitions, outdated results and never-needed results are separate parts of what Claude reads.